`field_values.json` is the file in which Claude records the values to enter into a fillable PDF when it follows the pdf skill from anthropics/skills. Each entry has four keys: `field_id`, `description`, `page` and `value`. Two of them must agree with the extracted field list: `field_id` must match the ID from `extract_form_field_info.py`, and `page` must match the page value in field_info.json, the file that script writes. The skill's example entry is:

```
{
  "field_id": "last_name", // Must match the field_id from `extract_form_field_info.py`
  "description": "The user's last name",
  "page": 1, // Must match the "page" value in field_info.json
  "value": "Simpson"
},
```